**Indirect prompt injection defenses and mistaken suspicion in Claude Sonnet 5.5**

Indirect prompt injection refers to malicious instructions that arrive through tool results or other content a model reads during a task. Claude Sonnet 5.5 is trained to resist it, and sometimes applies that resistance to a genuine message typed mid-task. This can happen when the message sits inside a `tool_result` block or in a mid-conversation system message directly after a tool result. The model may report that the tool result contained text posing as the user, then ignore it or ask for confirmation.